**Remove Federation Rule Workspace is idempotent**

Remove Federation Rule Workspace, the Claude API endpoint that disables a workload identity federation rule for a workspace, is idempotent. The request `DELETE /v1/organizations/federation_rules/{federation_rule_id}/workspaces/{workspace_id}` succeeds even if the rule's enablement for that workspace was already removed. Sending the same DELETE a second time, with an `org:admin` OAuth access token as before, succeeds again.